Three attempts, three refusals: Elif, a backend developer in Istanbul, wants a few tool servers available on her claude.ai account. One has a very long label, one has a host name with Turkish letters, and one runs on a plain `http://` address.

Claude Code's `claude mcp add --web` turns a remote MCP (Model Context Protocol) server into a claude.ai connector, and it checks both arguments before going further.

For the long label, it prints `The name must be 1 to 128 characters`, and she changes the name to meet the limits the message lists. For the Turkish host name, it prints `--web needs the host name in ASCII` and shows the host name to use, which she puts in the address. For the third server, it prints `--web needs an https:// address`. An `http://` server goes into her Claude Code configuration with `claude mcp add --transport http` instead.